**A role that sounds necessary and isn't**

Lena administers IT for an architecture practice. She has decided that Claude, working in Slack, will call Google Cloud as an account made just for it. Browsing the role list, she spots one whose name suggests it's how you let someone use such an account, and she almost grants it.

The role is **Service Account User** (`roles/iam.serviceAccountUser`), and a Claude Tag Google Cloud identity connection shouldn't receive it. It includes `iam.serviceAccounts.actAs`, which lets Claude attach a service account to a workload it can create. Code running there could obtain a Google credential that works outside Claude.

The form of the connection in which Claude acts as a service account works without that permission. What it uses is **Workload Identity User** (`roles/iam.workloadIdentityUser`), granted on the service account's own IAM policy. Lena keeps `iam.serviceAccounts.actAs` away from both the federated identity and the service account.